**Q: I'm running a long eval-improvement loop on my Claude app in Claude Code. Why delegate to a brand-new subagent every round? Couldn't my main session read the failures?**

A fresh analyzer subagent each round keeps the outer session, the one that runs the loop, from accumulating transcript content in its own context. The subagent, spawned with the Claude Code Task tool, reads the train-split transcripts and hands back a proposed change with a short rationale. The outer session gets that proposal without reading the transcripts itself. Spawn one new analyzer for each round that needs analysis. Rounds where the next change is already clear can skip it.